A saving of $1.26 USD set against $2.47 USD of consultations offsets about half of what the advice cost. Anthropic measured that on August 24 to 25, 2026, on its internal agentic-coding benchmark, where the saving was relative to Claude Opus 5 working alone at its default effort. The configuration cost $6.21 USD per attempt, averaged about two consultations per attempt, and was then the most accurate one measured. It joined a Claude Opus 5 executor to a pre-release Claude Fable 5.1 advisor.